# Decision Guide: Choosing a First Use of Claude at an Investment Firm

Anthropic's guide "The AI Investment Firm" states the rule on its "Key implementations by strategy" page: "Where to start with Claude depends on where a firm's people spend their hours." It adds that each kind of firm also has processes the others don't. The guide's team pages, in contrast, apply whatever the strategy. Three cases follow.

**If your firm is quantitative or systematic,** start with Claude Code inside the research codebase. The processes the guide treats as distinctive for you are agent fleets that propose, implement and score signals, and the replication of papers on your internal data.

**If your firm is in private equity,** put Claude on data-room reading (going through the documents shared for a deal), the deal model and the investment-committee memo. Your distinctive processes reach across the portfolio. One is monitoring across companies, and the other is bringing the firm's playbook into the portfolio companies.

**If you are a wealth management firm or financial advisor,** begin with client review prep, portfolio reporting, meeting notes and follow-ups. The process specific to you is a pre-meeting brief on each household. It draws on the household's holdings, its financial plan and the CRM, the firm's customer relationship management system.

**In any of these cases,** read the strategy entry together with the team pages, because the strategy page covers only what is specific to each kind of firm.